Claude Models on Google Cloud comes in two forms, Anthropic managed and Google managed. For the Claude 4.6 generation and later, both write model IDs in the same format as the Claude API:

```text
claude-{name}-{major}[-{minor}]
```

This is the dateless format seen in IDs such as `claude-opus-4-7` and `claude-sonnet-5`. The match across both Google Cloud offerings holds for the 4.6 generation onward. For earlier models, the Google managed offering formats the snapshot date differently.